A user who signs in with Claude a minute after an Admin moves the app to RS256 could get an ID token signed with either algorithm. If the app's library accepts only RS256 or only ES256, it might reject that sign-in, so accepting both is recommended where the library allows it. The cause is timing in the Sign in with Claude beta: the **ID token signing algorithm** switch takes effect within 2 minutes.